Giving a Claude agent reusable domain expertise can be done by attaching it to the agent or by loading it from a repository. The repository option means mounting a GitHub repository on the session so that skills load from there. The attachment option means listing them in the agent's `skills` array. These are the two methods that Managed Agents provides for Agent Skills, Anthropic's modular packages of instructions and optional scripts or templates.